Git gives a Claude agent both a log of what has been done and checkpoints that can be restored, which makes it a good fit for state tracking in long tasks. Claude's latest models perform especially well at using git to track state across multiple sessions, according to Anthropic's prompting guidance for current models, including Claude 4.6 and later models and Claude Haiku 4.5. A prompt for a fresh context window can, for instance, direct Claude to review the git logs before it continues.